When Claude Code reaches a cloud provider through an LLM gateway, you may want it to skip that provider's authentication. The environment variable to use depends on the provider. For Amazon Bedrock Mantle, where the skipped step is AWS authentication, it is `CLAUDE_CODE_SKIP_MANTLE_AUTH`. For Google Cloud's Agent Platform, where the skipped step is Google authentication, it is `CLAUDE_CODE_SKIP_VERTEX_AUTH`. Note that the Agent Platform variable carries `VERTEX` in its name rather than the platform's name.